**"Model IDs and versioning" on Claude Platform**

"Model IDs and versioning" is the Claude Platform page that explains how three parts of Claude model naming work: model IDs, aliases and pinned snapshots. Its address is https://platform.claude.com/docs/en/about-claude/models/model-ids-and-versions. A model ID is the string that identifies a model on a given platform. Claude Mythos 5.1, which is limited to verified organizations, has the ID `claude-mythos-5-1` on the Claude API and Microsoft Foundry, and `anthropic.claude-mythos-5-1` on Amazon Bedrock.